A product manager at a legal-billing startup has to turn "get us into Claude" into a project plan and doesn't know what comes first. The deliverable is a Claude plugin, a package people add once, and building and publishing one follows seven steps in order:

1. Lay out the plugin folder and manifest, and reference any MCP server it uses.
2. Write the skills, the `SKILL.md` files that teach Claude workflows.
3. Build the MCP server if the plugin must reach a product or data.
4. Add interactive UI with MCP Apps, which is optional.
5. Test the plugin in Claude.
6. Publish by submitting the plugin to Anthropic's directory, submitting its MCP server as a connector, and maintaining the listing.
7. Measure whether people use it.

Her billing data lives in the product, so step 3 applies.